When someone says "send this tomorrow" about a GoHighLevel SMS or email, the message can be set to go out at a later date and time, one message at a time and after approval. The same capability lists the scheduled messages waiting for a person and can cancel them, again after approval. In the Conversations & SMS for GoHighLevel plugin from MakeBox, this is the `schedule-message` skill.